**Two of our developers keep picking up the same job without realising it. Does KoalaFix do anything about that, and can I see what's stuck waiting on me?**

KoalaFix, a shared memory connector for software teams that use several AI tools, has a tool for each need. With `work`, you can claim a task, see overlapping work, finish the task or hand it to a teammate, so a developer claiming a job can see where it overlaps with someone else's. The `open` tool lists open items. It shows what is waiting on you or on the team, who owns each item and how it closes.